A ticket classifier built on Claude Haiku 5.5 with no reasoning step is about to be pointed at Claude Sonnet 5.6, a model whose thinking is always on. Its Messages API request still carries `thinking={"type": "disabled"}`, and that setting will fail on the new model. The team should take out the thinking-off setting ahead of the migration and use `low` effort instead. Because low effort works whether or not a model lets thinking be turned off, it is the portable setting of the two.